Several hours a day is the time saving that one Miro employee reported from automating routine work. The hours come from three areas: Slack and email triage, meeting preparation and project documentation. The estimate belongs to Kate Hostetler, Miro's Senior Product Marketing Manager, who gave it to Anthropic when describing the automations she runs with Claude Cowork.